A spend of `"0"` for a Claude Enterprise member who is clearly active does not prove that they have spent nothing. When the spend reading is unavailable for a time, the Spend Limits API reports zero in place of failing, so that value can mean either no spend or no reading. The field affected is `period_to_date_spend`, and code that consumes it should regard the figure as informational.